A signed contract, a patient referral and an insurance form are the three examples that one Claude marketplace listing gives of documents its users send by fax. In each case, the listing says, the user handles the fax from within Claude instead of moving to a separate app. These examples appear on the page for Fax.Plus, the cloud-based fax plugin for Claude.